**How do I change an existing federation rule through the Claude API without recreating it?**

Call Update Federation Rule, a beta endpoint of the Claude API: `POST /v1/organizations/federation_rules/{federation_rule_id}`. A workload identity federation rule binds an external OIDC identity to Anthropic and mints OAuth access tokens for it. The `federation_rule_id` path parameter is the ID of the rule you want to change. The update is partial, so the body carries the fields you want to modify. Authenticate with an OAuth access token that has the `org:admin` scope, because Admin API keys are not accepted. This request changes the description:

```bash
curl https://api.anthropic.com/v1/organizations/federation_rules/$FEDERATION_RULE_ID \
    -H 'Content-Type: application/json' \
    -H 'anthropic-version: 2026-10-21' \
    -H "Authorization: Bearer $OAUTH_TOKEN" \
    -d '{"description": "Production deploy pipeline"}'
```